**Asking for two kinds of early preview**

Aisha is building a tutoring app on Claude Managed Agents (beta) on Amazon Bedrock. Her stream already previews the agent's reply text, and she also wants a cue when the agent begins reasoning. She wonders whether that takes a second connection.

One connection is enough. On the Stream Session Thread Events endpoint, `event_deltas[]` is an optional array of `BetaManagedAgentsBedrockDeltaType`, whose values are `agent.message` and `agent.thinking`. The query parameter accepts one or more event types and may be repeated:

```http
GET /anthropic/v1/sessions/{session_id}/threads/{thread_id}/stream?event_deltas[]=agent.message&event_deltas[]=agent.thinking
```

Only previews of the requested event types are sent, which explains why listing `agent.message` alone gave Aisha no thinking cue. With both listed, she gets `content_delta` fragments for messages and a start-only signal for extended thinking. All previews are best-effort, and a final event, when produced, holds the complete content.